Administrators who restrict models in Claude Code get that restriction on delegated work as well. A background agent's model picked in the dispatch picker is checked, and so is an advisor chosen with `--advisor` or `advisorModel`. For subagents and agent team teammates, the check covers teammate models, `CLAUDE_CODE_SUBAGENT_MODEL`, the `model` parameter of the Agent tool, and `model` in subagent frontmatter. On v2.1.197 and earlier it includes the `/agents` wizard's model picker. The setting behind all of these is the `availableModels` allowlist.